**Annotated tour: a patient, a diagnosis and a measurement in FHIR R4**

Three samples from the resource examples reference of the `fhir-developer` skill show how a person, a diagnosis and a reading are recorded. The skill is part of Anthropic's Claude for Healthcare plugin, which is experimental and not validated for clinical use.

**The person.** The reference says that Patient has no required fields and that all of its elements are optional. The sample still fills in the following:

```json
{
  "resourceType": "Patient",
  "id": "example",
  "meta": {"versionId": "1", "lastUpdated": "2024-01-15T10:30:00Z"},
  "identifier": [{"system": "http://hospital.example.org/mrn", "value": "12345"}],
  "name": [{"family": "Smith", "given": ["John"]}],
  "gender": "male",
  "birthDate": "1990-05-15"
}
```

Here `identifier` is an array of `system`/`value` pairs, and `given` is an array inside `name`, beside `family`.

**The diagnosis.** A Condition needs only `subject`, which in the sample is a reference to a patient. The reference notes that `code` and `clinicalStatus` are optional, yet the sample includes both. Its `code` is SNOMED CT `73211009`, displayed as "Diabetes mellitus", from `http://snomed.info/sct`. Its `clinicalStatus` is `active` (system `http://terminology.hl7.org/CodeSystem/condition-clinical`). It also has a `verificationStatus` of `confirmed` (system `http://terminology.hl7.org/CodeSystem/condition-ver-status`).

**The measurement.** The vital-signs Observation uses one vocabulary for what was measured and another for the unit. LOINC code `8480-6` from `http://loinc.org` identifies systolic blood pressure. The quantity shows `mmHg` as its unit and gives the code `mm[Hg]` from `http://unitsofmeasure.org`:

```json
"valueQuantity": {"value": 120, "unit": "mmHg", "system": "http://unitsofmeasure.org", "code": "mm[Hg]"}
```